# Spot the errors: a draft setup checklist for the Safety Cases API

A teammate drafted these lines for a team that calls the Safety Cases API (beta) on both Claude Platform and Claude Platform on AWS. Each line contains a mistake.

**Draft 1:** "The Safety Cases API is standalone, so there is nothing to enable."
*Correction:* It is part of the Compliance API, which must be turned on first. The same holds on Claude Models on Google Cloud (Anthropic managed).

**Draft 2:** "On Claude Platform, if the test list is empty, replace the key."
*Correction:* Set `ANTHROPIC_ADMIN_KEY` to the Console Admin API key and list Safety Cases. A 200 proves that the key works, with or without entries.

**Draft 3:** "A 404 on that test means we have no cases yet."
*Correction:* 401, 403, and 404 all mean that the key can't list cases. Verify that the entire key was sent, create another Console Admin API key, and retry.

**Draft 4:** "If the new key gets 403, keep creating keys until one works."
*Correction:* A 403 or 404 with the new key says that the API isn't available to the organization.

**Draft 5:** "On AWS, query each region and merge the results."
*Correction:* One region's base URL is enough, since each returns the cases of all regions.

**Draft 6:** "On AWS, send `anthropic-workspace-id` and skip `anthropic-version`."
*Correction:* The two are reversed. The workspace header is unnecessary there, while `anthropic-version` belongs on every request on every platform.